The `allowed_domains` list for a roster agent's web tools should sit inside the coordinator's allow-list in a Claude Managed Agents multiagent session (beta). A roster agent is one that the coordinator can delegate to, and its allow-list is intersected with the coordinator's. If the two are disjoint, `web_search` or `web_fetch` remains present for that agent, yet each call fails with `url_not_allowed`.